**Worked example: starting teammates in Claude Code after 2.1.178**

A developer on Claude Code 2.1.183 wants several agents working on one project and has old notes that begin with calling `TeamCreate`. Those notes are out of date. Version 2.1.178 removed both the `TeamCreate` and `TeamDelete` tools from agent teams.

She sets the experimental flag and starts a session:

```bash
export CLAUDE_CODE_EXPERIMENTAL_AGENT_TEAMS=1
claude
```

With that variable set, the session already has one implicit team and needs no setup step. Teammates are spawned directly through the Agent tool's `name` parameter. Her notes also mention `team_name`; the Agent tool still accepts that parameter but ignores it.

She works in auto mode, where a classifier reviews actions. Since 2.1.178 the classifier evaluates subagent spawns before launch. That change closed a gap in which a subagent could request a blocked action without review.

One of her agent definitions names a model in its frontmatter. Version 2.1.183 added a warning for a requested model that is deprecated or automatically updated to a newer model, and the warning covers models set in agent frontmatter, so she would be told if that applied. In print mode (`-p`) the warning is shown on stderr.

While subagents run she watches the subagent panel, improved in 2.1.181. The list caps at 5 rows with scroll hints, and a subagent that sits idle is hidden automatically after 30 seconds. To open a URL in fullscreen mode she uses Cmd+click on macOS; the changelog also lists Ctrl+click. Version 2.1.181 made that a requirement to match native terminal behavior.